The Chat SDK × Claude Managed Agents quickstart has two deployment routes. One is `npm start` with `HOST=0.0.0.0` (set only after replacing the demo `getUser`), which gives one long-lived process that holds streams as long as a turn needs. The other is any host that can run a Hono app, because the `/api` routes are one platform-neutral Hono app in `src/app.ts`: mount `deployedApi()` and serve the page statically. Duration rather than runtime is the binding constraint, as `/api/chat` stays open for the whole turn and serverless caps are often seconds.